**Q: If I swap my advisor from `claude-sonnet-5` to `claude-haiku-5-5`, will any of my existing pairings stop being accepted?**

None will. For the Claude API's advisor tool (beta), Claude Sonnet 5 and Claude Haiku 5.5 are supported as advisor by exactly the same executors, meaning the models set in the request's top-level `model` field that perform the task and consult the advisor. There are five:

- Claude Haiku 5.5
- Claude Sonnet 5
- Claude Opus 4.6
- Claude Sonnet 4.6
- Claude Haiku 4.5

A pair that's valid with one of these advisors stays valid with the other, so Haiku 5.5 can even advise a Sonnet 5 or Opus 4.6 executor. Outside those five, for example with Claude Sonnet 5.5 or Claude Opus 4.7 executing, both advisors trigger a `400 invalid_request_error`.